`inferenceIdpOidc` is a managed-configuration key in Claude Desktop on 3P, shown in the app as "Identity provider (OIDC)". It is an object, available since version 2.7032.0, that describes the organization's OpenID Connect (OIDC) identity provider. The app uses it when `inferenceCredentialKind` is `external-idp`. After the user signs in, the user's token is sent as the Bearer credential to the organization's gateway, proxy, or server. That receiving system must check the token's audience, the `aud` claim. If it skips the check, it accepts any token from the tenant.